**The `"omitted"` thinking display value and progress updates**

`"omitted"` is the default value of the thinking `display` setting on Claude models that support progress updates, including `claude-fable-5-2`, `claude-opus-5-6` and `claude-sonnet-5-5`. Progress updates (beta) are short notes written before tool calls and delivered as `thinking` blocks in Claude API responses. With `"omitted"` in effect, those update blocks are left empty, so the application receives no update text to show.